**Level 6: Bash Execution Testing**

Bash Execution Testing is the sixth level of slash command testing described in the testing-strategies reference of the command-development skill (plugin-dev plugin, anthropics/claude-plugins-official). It covers the !` syntax, with which a Claude Code slash command runs bash commands inline. A tester confirms that these commands execute correctly, that their output ends up in the prompt, and that failures are handled. The fourth item is a security check: only allowed commands run.